**Worked example: sizing a Claude request that carries a tool definition**

Suppose a weather assistant on `claude-opus-5-6` asks one short question and offers Claude one client tool, meaning a tool that the developer describes with a `name`, a `description` and an `input_schema`. The Claude API's token counting endpoint, `messages/count_tokens`, accepts the structured inputs of a normal message request, including system prompts, tools, and base64 images and PDFs. The `tools` list therefore goes into the Python SDK call as written:

```python
import anthropic

client = anthropic.Anthropic()

response = client.messages.count_tokens(
    model="claude-opus-5-6",
    tools=[
        {
            "name": "get_weather",
            "description": "Get the current weather in a given location",
            "input_schema": {
                "type": "object",
                "properties": {
                    "location": {
                        "type": "string",
                        "description": "The city and state, e.g. San Francisco, CA",
                    }
                },
                "required": ["location"],
            },
        }
    ],
    messages=[{"role": "user", "content": "What's the weather like in San Francisco?"}],
)

print(response.json())
```

The output is `{ "input_tokens": 403 }`, a single total for the request's input tokens.

That 403 is not necessarily the billed amount. A count might include tokens that Anthropic adds automatically for system optimizations. Developers are not billed for system-added tokens, and billing reflects only their own content.

Changing the tool list can change whether the call works at all. A second client tool is supported and is counted the same way. Adding the advisor tool is also supported, with the limit that the count covers only the executor's first sampling call. Adding any other server tool, such as web search or code execution, makes the counting request return an error.